A developer adding a new feature to an app built on the Zoom Windows Meeting SDK can, once the SDK's shared architectural pattern is understood, work from the `.h` header files alone, because every feature follows that same pattern. This claim comes from the Zoom plugin in Anthropic's knowledge-work-plugins repository on GitHub, in the `partner-built/zoom-plugin` directory. The document that makes it is a Windows Meeting SDK concept guide titled "SDK Architecture Pattern: The Universal Implementation Formula".